Two of the ways to observe a running agent session come with preconditions. SSM parameters begin working once `ssm:PutParameter` is granted, and the ones to read are `/claude-code/session-id` and `/claude-code/current-issue`. Screenshots stored in S3 appear when the agent generates a frontend, and obtaining them requires setting an environment variable. In Anthropic's riv2025-long-horizon-coding-agent-demo, the archived AWS re:Invent 2025 repository whose LEARNINGS.md documents both signals, that variable is `SCREENSHOT_CDN_DOMAIN`.